**After auto mode denies calls because a hook edited the input, do I need to rip out the hook right away or rerun everything by hand?**

You need neither step as a first move. In Claude Code, when a hook or mod changes a call's input after the server has reviewed it, auto mode denies that call and may deny later calls in the same Claude response. Claude is able to issue each denied call a second time, which gives the server a chance to review it. Your part is small: answer the permission prompt if one opens.

There is one exception. If Claude's reply says auto mode couldn't check the call, you do have to act, by stopping the change or approving the call yourself and then asking Claude to try again.